The quarter's budget at a nonprofit is used up, and the systems administrator has been told to turn down a request to raise a spending cap. She would rather do it from her Go maintenance tool, which already knows the request's ID.

Denying a spend limit increase request is a beta operation in the Anthropic Go SDK: `client.Beta.Organization.SpendLimits.IncreaseRequests.Deny`. The method sends POST /v1/organizations/spend_limit_increase_requests/{spend_limit_increase_request_id}/deny. Besides the context and the ID string, it takes a body of type `anthropic.BetaOrganizationSpendLimitIncreaseRequestDenyParams`.

```go
// client: the SDK client; ctx: a context.Context
// body: anthropic.BetaOrganizationSpendLimitIncreaseRequestDenyParams
req, err := client.Beta.Organization.SpendLimits.IncreaseRequests.Deny(ctx, spendLimitIncreaseRequestID, body)
if err != nil {
	return err
}
```

What comes back is `(*anthropic.BetaSpendLimitIncreaseRequest, error)`. That is the same type `IncreaseRequests.Get` returns, so code that displays a fetched request also accepts the result of a denial.